**Would a ten-minute or six-month expiry work on a Claude Files API upload?** *In our Java app, some files are throwaway and others we'd keep half a year. I planned to pick a value now and adjust it afterwards if needed.*

Neither value fits, and adjusting afterwards isn't possible. In the Claude Java SDK (2.56.0 or later, using `client.files()` with no beta header), `expiresInSeconds` on `FileUploadParams` takes a whole number of seconds from 3,600 (1 hour) to 7,776,000 (90 days). Ten minutes falls below that range and six months exceeds it. The countdown is measured from the upload, and once set, the expiry can't be changed.

Expiry also isn't a guaranteed-deletion control. Before relying on it for data handling, read the File expiration topic in Anthropic's Files documentation.